Reading the backlog of a self-hosted Claude Managed Agents environment (beta) takes one call in any client. In Python, with `client = anthropic.Anthropic()`, pass the environment ID and then read `stats.depth` (unclaimed items) and `stats.pending` (claimed, unacknowledged items):

```python
stats = client.beta.environments.work.stats(os.environ["ANTHROPIC_ENVIRONMENT_ID"])
```

| Client | Stats call |
| --- | --- |
| Python, TypeScript, Ruby | `client.beta.environments.work.stats()` |
| Go, C# | `client.Beta.Environments.Work.Stats()` |
| Java, Rust | `client.beta().environments().work().stats()` |
| PHP | `$client->beta->environments->work->stats()` |
| CLI | `ant beta:environments:work stats` |